Kwame changed a single skill in his finance team's plugin and planned to upload only that file. He had also edited the plugin's `name` in its configuration to something catchier.

Both ideas conflict with Create Plugin Version in the Claude Enterprise Plugins API. The files sent to `POST /v1/organizations/plugins/{plugin_id}/versions` must include the manifest, located at `.claude-plugin/plugin.json`, so a lone skill file is not enough. The `name` in that uploaded manifest must also equal the `name` of the Plugin receiving the version.

Kwame restores the original `name` and adds the manifest to the form alongside the version's other files:

```bash
-F 'files[]=@plugin.json;filename=.claude-plugin/plugin.json'
```

If he uploads a `.zip` or `.plugin` archive, the manifest has to be among the files inside it.